Priya builds a recipe app for iPhone and has switched her `LanguageModelSession` from Apple's on-device model to Claude. Her error handler only checks for Apple's `LanguageModelError`, so some failures fall through to a generic "something went wrong" banner, and she wants to show a different screen for each cause.

She is using Claude for Foundation Models (`ClaudeForFoundationModels`), the beta Swift package that makes Claude a server-side model for Apple's Foundation Models framework on iOS, macOS, visionOS and watchOS 27. When the provider hits an error that has no matching `LanguageModelError`, the package throws a `ClaudeError` instead. Priya can match its cases in `catch` clauses and send the user to the right flow:

```swift
do {
  let response = try await session.respond(to: prompt)
  print(response.content)
} catch ClaudeError.missingCredential {
  // Prompt for an API key.
} catch {
  // Foundation Models errors and transport errors.
}
```

The package's APIs may change before general availability.